Teams that want automated reviews to catch a bug resembling one seen before need an agent that retains debugging patterns between sessions and also copes with lengthy reviews. With Claude Sonnet 4.6, retention comes from the memory tool, where Claude records patterns and gradually accumulates team-specific knowledge about code quality. Lengthy reviews are kept manageable by context editing, the feature that manages context automatically. Combining the two produces a code review assistant, and connecting it to claude-code-action lets it review GitHub PRs.